`"latest"` has a side effect on prompt caching when it is the `version` of a custom Agent Skill in Claude Messages API requests. Publishing a new version of the Skill can invalidate the cached prefix if that version changes the Skill's description. Pinning the custom Skill to a specific version ID, such as `skver_01AbCdEfGhIjKlMnOpQrStUv`, helps caching because a newly published version is not picked up by those requests.